A freelance engineer is building a booking tool for a yoga studio that teaches classes over Zoom. The tool has to add classes, shift their times, show the exact schedule, and cancel either a class or a single occurrence of one. He asks which Zoom interface to build on.

The zoom-mcp skill in the Zoom plugin for Claude, found in Anthropic's knowledge-work-plugins repository, answers that the Zoom REST API is the tool for these jobs, and Zoom MCP is not. It lists four operations for REST:

- create a meeting
- reschedule or update a meeting
- list scheduled meetings deterministically
- delete a meeting or occurrence

Every feature of the studio's tool appears on that list. The skill's reasoning is that the current Zoom MCP surface exposes no deterministic meeting create, update, list or delete tools.